**The Apollo 11 comparison in the Claude Cookbook knowledge graph guide**

The Apollo 11 example put one question to `claude-sonnet-5-5` twice: "Which locations are connected to people who were part of Apollo 11, and how?" Given the 2-hop neighborhood of the Apollo program node as triples, the model named the Moon as the only location directly linked to the crew. It kept direct edges apart from indirect chains through the Apollo program and noted missing edges, such as no explicit "part of" edge for Neil Armstrong. Without the graph, it listed many birthplaces, schools and mission sites from pretraining.